Output-token prompting, editing a prompt so that Claude generates fewer tokens, affects speed as well as spend. Streamed tokens are latency that the user perceives directly, so this lever rises in priority for latency-bound products. One customer self-reported output-token cuts of about 11% with quality flat or up. That number is a practitioner report and not a benchmark measurement, so check the effect on your own eval.